Three chores fill the ticket for a laundry-pickup service's new Java assistant: write a JSON description of the booking function's arguments, write code that turns Claude's arguments into a Java object, and find where to set `strict: true`, which the team lead requested.

All three disappear with the tool runner in Anthropic's Java SDK, which is in beta. The tool runner executes tools when Claude calls them and handles the request/response cycle. A tool is declared as a `BetaRunnableTool` that pairs an input class with a function. From that class the SDK generates the JSON schema and the input parsing, and it marks the tool `strict: true` on its own, so the tool uses strict tool use without an extra setting.

```java
BetaRunnableTool bookPickup = BetaRunnableTool.of(
    BookPickup.class,
    input -> BetaToolResultBlockParam.Content.ofString("Booked for " + input.day));
```

The developer writes only `BookPickup`, with a public `day` field, and the lambda.